When Anthropic records an `anthropic_access` or `cmek_preserve` event for a Claude Platform organization, that event is appended to a signed Merkle tree belonging to that organization alone, provided the tree already existed when the event was recorded. Entries in it are only ever added. Its identifier, known as the origin, is `axt.anthropic.com/<your organization UUID>` and never changes while the organization exists. This structure is the Access Transparency transparency log, a beta feature that Anthropic maintains when Access Transparency is enabled.